**The two forms of computer use**

The computer toolset and the `computer_20251124` tool are alternative ways to declare computer use, Claude's desktop control feature, on the Claude API. The toolset, whose type is `computer_toolset_20260801`, is the current form, and `computer_20251124` is the earlier one. A request carries one or the other, since the two forms can't share a request. The current form looks like this in `tools`:

```json
{"type": "computer_toolset_20260801"}
```